`workspace_created_incomplete` is an HTTP 503 error code from the Claude API's Create Workspace endpoint, `POST /v1/organizations/workspaces`. It means the Workspace was created, but some of what the request asked for did not take effect, or may not have. The create request must not be sent again. The error's `message` says what to do with the Workspace at `workspace_id`.